**Changing tools mid-conversation without editing `tools`**

Altering the `tools` parameter partway through a conversation has a cost: the prompt cache is missed for all the content already sent. The `inline-tools-2026-09-15` beta offers another route, in which a tool change travels as a message and the original `tools` list goes out unchanged on each request. In the Anthropic TypeScript SDK, the beta tool runner (`BetaToolRunner`) builds those messages for you through two methods, `addTools()` for new tools and `removeTools()` for dropped ones.